**Deleting my Claude account: what happens to the credit balance?**

*Deleting account. Unused usage credits refunded?*

No. When you delete your Claude account, any usage credits left on it are forfeited and you don't get the money back. Usage credits are the prepaid funds that Pro, Max, and Ultra subscribers use to continue past their plan limits, and they only work with an active paid plan, so spend the balance before you delete. A few other account changes are handled differently: credits bought directly from Anthropic are refunded if you upgrade to Team in place, move your personal account to an organization, close it with Start fresh, or it closes at a domain claim deadline. Refund exceptions also apply for fraud or where local law requires them.